Linux, macOS, and Windows are the three operating systems that a remote machine can run when a Claude Desktop user wants Claude Code to work on it. A user who manages a Windows machine can connect to it, and so can a user who manages a Linux or macOS one. The connection is made through SSH sessions, a feature of the Code tab in Claude Desktop.